Once a module has been rewritten and reviewed, the code-modernization plugin's `modernize-transform` command closes with a summary from Claude: how many tests pass, how many cases were executed, how many lines of legacy code were retired, and where the artifacts can be found. Updating the report page follows, but it is not allowed to hold things up; a failure, or the absence of `python3`, earns a one-line mention and Claude moves on. The update is done by `build_report.py`:

```
python3 "${CLAUDE_PLUGIN_ROOT}/scripts/build_report.py" $system
```